**Q: Surely our SDK helper would throw an exception if a Claude API message thread broke mid-conversation?**

Not necessarily. A message thread lets each call after a conversation's first send only its new messages. When one of those follow-up calls (a continue) can't go on, the whole conversation is uploaded again, which is slower than never using a thread. An SDK helper may do that resend, or drop the thread, without any error reaching your code, so exception handlers and error dashboards can stay quiet throughout.

The evidence is in request size. Record the bytes of each outgoing request, and count the large ones that appear after a conversation's first call. Report that count beside every timing you collect.